`budget`, `archived_at` and `async_tools` are fields of the session object that the beta Managed Agents endpoint Create Session (`POST /v1/sessions`) returns in the Claude API. `budget` is the session's enforced spend ceiling, or null when no budget is set. `archived_at` is the date-time when the session was archived, and null if it has not been. `async_tools` tells whether the agent can keep working and respond to messages while its tool calls run.